**Vetting a server URL before handing it to Claude**

Someone holding the URL of an unfamiliar MCP server should first ask who runs it, since only servers from trusted organizations should be connected to Claude. The authentication step is the next checkpoint, where the requested permission scopes deserve a careful read. A further habit is watching for a tool whose behavior changes unexpectedly. These checks belong to adding a custom connector, Claude's name for a remote MCP server added by URL, which can take actions on the user's behalf.